**Q: I told Claude Tag to always check with me before merging. That means it can't merge without my approval, so we can skip branch protection, correct?**

No, keep the branch protection. Telling Claude Tag (Claude in Slack) which decisions to bring back to you steers Claude, but it doesn't restrict Claude from deciding on its own. Anything you type goes into Claude's working context, where it can be forgotten or overridden.

A decision that must come back to a person needs an enforced control as well, one that lives outside the conversation. For merges, that control is branch protection. Repository permissions and required checks serve the same purpose for actions Claude must not take. Keep writing the instruction too, since it tells Claude when to come to you.